**The identical-content rule in prompt caching**

Prompt caching for Claude on Amazon Bedrock reads from the cache only when the content before the cache point, the marker that ends the cached region, is completely identical to that of the earlier request. Close similarity is not enough. Adding just the word "Please" to the beginning of the prompt prevents cache usage, and Claude has to process everything from scratch.